**Searching CDS models and CAP documentation**

A developer who works on an SAP Cloud Application Programming Model (CAP) project may need to look something up in CDS models or in the CAP documentation. Searching both is the stated function of one plugin in the Claude marketplace, which is a Model Context Protocol (MCP) server for AI-assisted CAP development. That plugin goes by the name CDS MCP.